The employment-legal plugin in Anthropic's claude-for-legal repository includes `/employment-legal:wage-hour-qa`, which answers jurisdiction-aware wage/hour questions by routing them against the jurisdictions in the company's footprint (the places where it has employees). It also has `/employment-legal:expansion-kickoff`, which plans the employment-law workstream when a new country is on the roadmap, and `/employment-legal:investigation-open`, which begins an internal investigation by creating the privileged workspace, starting the log and routing interviews.